**Worked example: giving Claude access to documents on a laptop**

Maya keeps her project documents in folders on her Windows laptop. Whenever she wants Claude's help, she opens a file, copies the text and pastes it into a new chat in Claude's web interface. Connectors exist to remove this step. They let Claude reach the place where the work is kept, so she can ask about the real file and stop explaining it from scratch.

She first picks the kind of connector. The rule of thumb follows the location of the work: a web connector usually fits a service hosted on the internet, like Notion or Slack, while a desktop extension usually fits local files and tools. Her documents are local, so she needs a desktop extension.

That choice changes where she uses Claude, because desktop extensions need the Claude Desktop app, not the web interface. In the app, on macOS or Windows, extensions let Claude interact with the file system, local applications and native features.

Maya's setup takes four steps:

1. She downloads and installs the Claude Desktop app.
2. She opens the app and goes to Settings > Extensions.
3. She browses the available extensions, picks one for local file access and clicks Install.
4. She completes the additional setup steps specific to that extension.

Local file access covers reading and organizing documents, which matches her need. Other kinds of extension offer browser control for automated web tasks and integration with native desktop applications.